**Decision guide: choosing effort for research and knowledge work on Claude Fable 5**

Effort is a per-request setting on Claude Platform that trades cost for intelligence. Anthropic measured it with Claude Fable 5 on four benchmarks: WideSearch, DeepWideSearch, BrowseComp and GDPval. The results suggest which level to try first.

*Try `medium` when accuracy has to stay where it is.* On Claude Fable 5, `medium` reached the same accuracy as the default effort while costing about 70% to 87% as much. None of the four benchmarks showed a measurable benefit from the default over `medium`.

*Try `low` when a small loss is acceptable.* Claude Fable 5 at `low` scored 1 to 3 points lower, and cost per task dropped by a third to a half.

*Check whether your work resembles the tests.* WideSearch (Wong et al., 2025) poses broad web-research tasks, and the answer is a table of many rows scored on how complete and how accurate it is. Anthropic's run covered 200 problems, and each configuration ran 3 times. GDPval (OpenAI, 2025) asks for knowledge-work deliverables and scores them against a rubric for each task. Anthropic used 210 tasks from the released gold set and made a single attempt at each. Because the grader was a Claude model, the absolute GDPval scores can differ from published ones.

*Confirm before you switch.* These comparisons are meant as a guide. Run your own tasks at the candidate effort level and compare accuracy and cost per task with your current setting.